A plant operations supervisor depends on a maintenance-scheduling program written many years ago. Its screens confuse new staff, and it does not connect to the systems the company uses today. A complete software project to replace it has never made it into the plan.

Legacy system replacement is one of the uses that the Claude Marketplace listing gives for Base44, an app-building platform powered by Claude. The listing describes it as rebuilding outdated internal tools with a modern interface and current integrations, without a full development cycle. That addresses both of the supervisor's complaints, the dated screens and the missing connections. Because the listing says Base44 tools include frontend, backend, database and integrations, his operations team could rebuild the scheduling tool on its own.